**Q: I found the migration guide in the anthropic-sdk-python repo and assumed it would walk me through getting to version 2. It keeps talking about v1, though. Am I reading the wrong thing?**

For version 2, yes. The guide kept in the anthropic-sdk-python repository covers the earlier upgrade of the Anthropic Python SDK, from `0.x` to v1. The upgrade to version 2 of the SDK has its own migration guide, which lives in the Claude API docs. Use the repository guide when you are moving a `0.x` project to v1, for topics like the `httpx2` switch and the removed deprecated parameters. Use the Claude API docs guide when your target is version 2.